Whether a PowerPoint pitch deck is empty, already filled in, or badly formatted determines how Claude should handle it. Formatting problems on existing slides get targeted fixes drawn from a table titled "Common Failures". Slides that already hold content are edited by pulling out what is there, changing it and validating again. An empty template paired with source data goes through the Template Population Workflow. These three routes make up the workflow decision tree of the pitch-deck skill in Anthropic's anthropics/financial-services repository.